The owner of a surf school wonders whether an assistant will report her money in the wrong currency or assume her year ends in December. She would rather not fill in a settings form to prevent it.

In Anthropic's Small Business plugin, the smb-onboard skill handles this during first setup. Its happy-path pass criteria require Claude to read the country, currency and financial year end from the connected ledger, meaning the bookkeeping tool, and to say so in one line. In the example transcript, after a made-up owner connects Xero, Claude says: "I can see the business is in Australia, invoicing in AUD, with a 30 June year end — I'll keep that on file."

These three locale fields are then filled in on the business profile that the owner reviews:

```
Country: AU
Currency: AUD
Financial year end: 30 June
```